"Data we did not include" is a heading in the access-request response template of the dsar-response skill, part of Anthropic's claude-for-legal privacy-legal plugin. In a reply to a Data Subject Access Request (DSAR), it lists each withheld category with its exemption and reason, and notes where data about other individuals has been redacted from support correspondence:

```markdown
**Data we did not include:**
- [Category] — [exemption and reason, e.g., "internal security logs — disclosure
  would compromise security measures"]
- [Data about other individuals has been redacted from support correspondence]
```